`shared/src/types.ts`, as specified in the Canopy build plan (`prompts/canopy/BUILD_PLAN.md` in the archived repository anthropics/riv2025-long-horizon-coding-agent-demo), turns Zod schemas into TypeScript types with the `z.infer` pattern. It imports `z` from `zod`, imports every schema under the `schemas` namespace, and then declares each type as the inferred type of one schema:

```typescript
import { z } from 'zod';
import * as schemas from './schemas';

export type CreateProject = z.infer<typeof schemas.CreateProjectSchema>;
export type Issue = z.infer<typeof schemas.IssueSchema>;
```